**We stopped keeping local transcripts once we adopted message threads. Will refusal handling force us to hold on to them after all?**

Keep the ability to resend the full conversation, because Resumable Messages (beta on the Claude API, header `resumption-2026-10-08`) needs it in two refusal situations on a message thread.

First, when you retry on another model with a refusal's resumption token, you send the whole conversation, either in a new create request or without `thread`. This holds whether the other model takes over or starts again.

Second, with server-side fallback, a thread doesn't store a response that comes from the fallback model. If that response pauses, resume it with its token plus the full conversation.